**Comparison: Visual Studio properties or CMake for a Zoom Meeting SDK app**

The Meeting SDK Windows reference in the partner-built Zoom plugin (Anthropic's knowledge-work-plugins repository) offers two build setups: a Visual Studio project properties template and, as an alternative, a CMakeLists.txt template.

**Tooling.** The Visual Studio Installer workloads that the reference requires are "Desktop development with C++" and the Windows 10/11 SDK. C++ CMake tools are optional and serve CMake projects. The CMake template asks for CMake 3.16 at minimum and makes C++11 required.

**Finding libraries.** The Visual Studio route lists Additional Library Directories by path: `$(SolutionDir)SDK\$(PlatformTarget)\lib` and the vcpkg `lib` folders for jsoncpp and curl. CMake locates those two packages with `find_package(jsoncpp CONFIG REQUIRED)` and `find_package(CURL REQUIRED)`, takes `SDK/x64/lib` and `SDK/x64/bin` as link directories, and includes `SDK/x64/h`, `SDK/x64/h/meeting_service_components` and `SDK/x64/h/rawdata`.

**What gets linked.** Additional Dependencies in Visual Studio are `sdk.lib`, `ws2_32.lib` and `%(AdditionalDependencies)`. The CMake target links `sdk.lib`, `JsonCpp::JsonCpp` and `CURL::libcurl`.

**Copying DLLs and config.json.** Visual Studio handles both in one post-build event that targets the output directory:

```cmd
xcopy /Y /D "$(SolutionDir)SDK\$(PlatformTarget)\bin\*.*" "$(OutDir)"
xcopy /Y /D "$(ProjectDir)config.json" "$(OutDir)"
```

CMake splits the job. A `POST_BUILD` custom command copies the DLL folder to the target's directory, and `configure_file` with `COPYONLY` places config.json in `bin`:

```cmake
add_custom_command(TARGET YourApp POST_BUILD
    COMMAND ${CMAKE_COMMAND} -E copy_directory
    "${CMAKE_SOURCE_DIR}/SDK/x64/bin"
    $<TARGET_FILE_DIR:YourApp>
)

configure_file(
    ${CMAKE_SOURCE_DIR}/config.json
    ${CMAKE_SOURCE_DIR}/bin/config.json
    COPYONLY
)
```